Sana joined a startup as its first operations hire and found that much of the company's activity lives on blockchains. She has no coding background and asked what she could realistically do by putting questions to Claude in ordinary English.

The Etherscan connector's listing in the Claude marketplace suggests five uses: investigating wallets and transactions, inspecting and auditing contracts, tracing token flows, monitoring gas, and answering onchain questions in plain language. Gas is the fee for using a network, and onchain means recorded on a blockchain. The listing says these work "across every major EVM network from one connector," EVM referring to the Ethereum Virtual Machine. Sana can add the connector and type questions such as where tokens from a company address went or what gas costs right now, and Claude can retrieve the public data with read-only tools.